Attackers can place harmful commands in Model Context Protocol (MCP) server configurations and spread them through legitimate channels such as repositories, documentation, and social media. Visibility helps here: a client's consent dialog lets the user see what a one-click install of a local server will execute before approving it. This visibility into installation commands is the benefit against supply chain attacks claimed by SEP-1024, created 2025-07-22, which also concedes that residual risks persist. Because SEP-1024 is Final, it does not reflect later protocol changes.